**From `Cache-Control: max-age` and DNS to MCP**

HTTP's `Cache-Control: max-age` and the TTLs used in DNS both attach a time-based freshness hint to a response so that it is not refetched without need. The Model Context Protocol can benefit from the same approach for the feature lists that clients request from servers. A developer familiar with either web mechanism will recognize the idea in SEP-2549, "TTL for List Results" (created 2026-04-09), which cites both as models for its time-to-live field, `ttlMs`.